Switching from the Claude app to a phone or tablet browser generally doesn't get a member around an organization's mobile block. Either block option applies to mobile browsers, and restrictions already in place extend to them starting December 9, 2026, with no admin action. Two exceptions remain. Mobile browsers that can't be detected stay unblocked, and Claude Design is among the few parts of Claude that still open there. This behavior comes from the Mobile app restriction setting on Claude Team and Enterprise plans.